Repeated server errors stopped the helper that Claude Code had assigned to map the navigation code in Dara's mobile app. She started copying her original instructions into a notes file, planning to open a new session and paste them in.

Dara doesn't need a new session. The helper is a subagent, an assistant that works in its own context window, and a subagent whose run ends on an API error reports that failure back to Claude. Once the underlying API error clears, she has two options in the same conversation: ask Claude to retry the task, or ask it to resume the subagent.

Timing is the condition. The usage limit or server error that ended the run should clear first. After that, a plain request such as "retry the navigation mapping task" or "resume that subagent" is enough.